**I can't find the Enterprise Frontier Safeguards switch for Bedrock in the Claude Console**

*Our team calls Claude through Amazon Bedrock. I've clicked through every menu in the Claude Console looking for a way to request Enterprise Frontier Safeguards for that traffic. Where is it hiding?*

You're looking in the wrong place. For Amazon Bedrock, Enterprise Frontier Safeguards (EFS) is handled on the AWS side. AWS is where you obtain access, and AWS is where you do the setup. The Claude Console isn't used for either step. EFS on Bedrock is a beta offering, and the instructions to follow are in AWS's setup guide at https://docs.aws.amazon.com/bedrock/latest/userguide/anthropic-efs-enterprise-data-controls.html.